"Field required" on a thinking block's signature means that the block reached the Claude API with no signature at all, because it was rebuilt without one. The response is a 400 `invalid_request_error`:

```text
messages.{i}.content.{j}.thinking.signature: Field required
```

Replace the rebuilt block with the one that came in Claude's response. Writing a thinking block by hand isn't possible.